Reconnecting video in an iOS app that uses the Zoom Contact Center SDK goes through the rejoin handler path. That is the final item in a list whose earlier steps are assigning `ZoomCCInterface.sharedInstance().context`, item-based service initialization, presentation with `fetchUI`, and passing the app's lifecycle callbacks on to the SDK. The list is the iOS Native pattern that the samples validation reference in the contact-center skill of Claude's partner-built Zoom plugin marks as confirmed.